**`CommandHandler::OnCommandReceived`**

`CommandHandler::OnCommandReceived` processes incoming command channel messages in the Windows Video SDK example of the Zoom plugin, from Anthropic's knowledge-work-plugins repository. It returns at once if the sender or the command is null. Otherwise it converts the `const zchar_t*` command to a `std::wstring`, logs it alongside `sender->getUserName()`, and calls the registered message handler when one has been set.

```cpp
void CommandHandler::OnCommandReceived(IZoomVideoSDKUser* sender, const zchar_t* command) {
    if (!sender || !command) return;
    
    std::wstring cmdStr(command);
    std::wcout << L"Command from " << sender->getUserName() 
               << L": " << cmdStr << std::endl;
    
    // Call user handler if set
    if (m_callback) {
        m_callback(sender, cmdStr);
    }
}
```